The Claude Platform on AWS, according to Anthropic's announcement of May 11, 2026, brought the full set of Claude API features to AWS customers for the first time. Anthropic also stated that all new features and betas ship on the Claude Platform on AWS the same day they go live on the native Claude API, so the release date is the same on both.